**`claude-science stop` and `rm ~/.local/bin/claude-science` on Linux**

These two commands remove the Claude Science desktop app from a Linux machine. The standalone app has closed, and Claude Science is now part of Claude. The first command stops the running app, and the second deletes the `claude-science` command itself:

```bash
claude-science stop
rm ~/.local/bin/claude-science
```

For an install in another location, `command -v claude-science` shows the path. Under Windows Subsystem for Linux (WSL), run the commands in the Ubuntu terminal. The `~/.claude-science` data folder stays in place. Delete it only after adding your work to Claude at claude.ai/move-claude-science. The app is no longer offered for download, even to reinstall.